To check whether the people on an email or in a meeting are attached to a Salesforce deal, Anthropic's `crm-autopilot` skill (small-business plugin) cannot simply select a column, because the information lives in a child object. It nests one query inside another instead:

```sql
SELECT Id, (SELECT ContactId, Role FROM OpportunityContactRoles) FROM Opportunity WHERE Id = ...
```

The child object named in the subquery is `OpportunityContactRoles`.